The Plugins page of the Claude marketplace (claude.com/marketplace/plugins) includes a plugin for client meeting work. Its listing says: "Prep for client meetings, handle follow-up, and pull briefs together from the tools you already use." The three jobs it names are preparing ahead of a meeting, dealing with follow-up, and assembling briefs from a person's existing tools.